The `tools` option of `EnvironmentWorker` (Go: `ToolsFunc`) customizes the tool list in a self-hosted Claude Managed Agents environment (beta). It is a factory: a function that receives the session's `AgentToolContext` and returns the tools. Left unset, it defaults to the standard agent toolset, and `EnvironmentWorker` manages the context and toolset automatically. A custom factory has to list every tool the agent can call, because the worker answers no other tool. In this Python example, `get_order_status` is a custom tool:

```python
worker = EnvironmentWorker(
    client,
    environment_id=environment_id,
    environment_key=environment_key,
    tools=lambda env: [beta_bash_tool(env), get_order_status],
)
```